**Deleting a skill with AWS credentials**

A team that authenticates with an AWS access key ID, secret access key and session token deletes a skill by sending a SigV4-signed request, with the region appearing in both the host name and the signing string:

```bash
curl https://aws-external-anthropic.$AWS_REGION.api.aws/v1/skills/$SKILL_ID -X DELETE \
    -H 'anthropic-version: 2026-10-21' \
    --aws-sigv4 "aws:amz:$AWS_REGION:aws-external-anthropic" \
    --user "$AWS_ACCESS_KEY_ID:$AWS_SECRET_ACCESS_KEY" \
    -H "x-amz-security-token: $AWS_SESSION_TOKEN" \
    -H "anthropic-workspace-id: $ANTHROPIC_AWS_WORKSPACE_ID"
```

The workspace ID comes from `$ANTHROPIC_AWS_WORKSPACE_ID`. This is the Claude Platform on AWS form of the beta Delete Skill endpoint.